The `User-Agent` header of each OpenTelemetry delivery request from the Claude API has the value `Claude-Platform`:

```http
User-Agent: Claude-Platform
```

A delivery request is the call that carries spans to a destination's OTLP endpoint. On Claude Platform on AWS, these requests come from IP addresses that can change. Deliveries there should be authenticated with a request header, and an IP allowlist should not be used for that purpose.